A release manager is signing off on a Windows app that embeds Zoom meetings. The developer copied method names from notes written some time ago, and she wants to know whether those names can be trusted for shipping.

The Zoom plugin's Meeting SDK Windows runbook, in Anthropic's knowledge-work-plugins repository, warns that SDK and API names can drift by version, and says to validate current names against the docs or raw docs before release. It lists where to look. The official documentation is at https://developers.zoom.us/docs/meeting-sdk/windows/ and https://marketplacefront.zoom.us/sdk/meeting/windows/annotated.html. The raw docs in the repository are under these paths:

```
raw-docs/developers.zoom.us/docs/meeting-sdk/windows/
raw-docs/marketplacefront.zoom.us/sdk/meeting-sdk/windows/
```

She asks the developer to compare each name in the code with those references before the build goes out.